A sales operations manager at a company on Claude Enterprise hears two complaints in one week. A colleague has trouble with a connector, and a reporting job that reads the activity feed behaves differently. She asks the admin team whether any organization settings moved.

Two Claude Compliance API activity types answer her. `org_connector_domain_guard_updated` records an Enterprise admin changing whether connectors are restricted to verified domains. `org_compliance_api_settings_updated` records an update to the organization's settings for the Compliance API itself.

The admin team filters `GET /v1/compliance/activities` by either name:

```http
GET /v1/compliance/activities?activity_types[]=org_connector_domain_guard_updated
```

Both names can go in the `activity_types[]` array to cover both questions at once. The team pages through the results until `has_more` is `false`.